**Q: A teammate's Python agent calls `get_final_message()` on streamed tool runner turns. What do I call in TypeScript to get the same thing from Claude?**

The TypeScript counterpart is `finalMessage()`, and you await it. First enable streaming by passing `stream: true` in the object you give to `client.beta.messages.toolRunner({...})`. The tool runner is a beta helper that runs your tools whenever Claude calls them. Once streaming is on, it yields `BetaMessageStream` objects, the same type name the Python SDK uses, with one stream per turn. `await messageStream.finalMessage()` returns the accumulated message for that turn.

```typescript
for await (const messageStream of runner) {
  for await (const event of messageStream) {
    console.log("event:", event);
  }
  console.log("message:", await messageStream.finalMessage());
}
```

Here `runner` is the value returned by `toolRunner`.